**My Claude response stopped at a limit partway through. Can the Ruby SDK pick up where it left off?**

Yes, from version 2.25.0 of the Anthropic Ruby SDK, released on 2026-12-22. That release added support for resumption, which continues a response that stopped at a limit. Resumption is a beta feature and takes two steps: send the `resumption-2026-10-08` beta, and enable `resumption`.

Version 2.25.0 also added support for server timeouts. The `server_timeout_minutes` setting controls how long the server works on a request. If your project is on 2.24.0 or earlier, upgrade first, since support for both features arrived in 2.25.0.